A QA engineer named Tomás lost Claude Code's browser connection in his terminal after his company locked down its tool servers. He found the right switch, pasted it into his repository's `.claude/settings.json`, then into `~/.claude/settings.json`, and nothing changed either time.

The switch is `allowClaudeInChromeWithManagedMcp`, which lets the built-in Claude in Chrome server run alongside a deployed `managed-mcp.json`. It has Managed scope, so user, project and local settings files cannot turn it on. Claude Code reads it only from the device's own managed settings, which means one of three places:

- an MDM-deployed plist
- an HKLM registry key
- a system `managed-settings.json` file

Tomás needs his administrator to set the key through one of those channels. In the file, it looks like this:

```json
{
  "allowClaudeInChromeWithManagedMcp": true
}
```

His machine also needs Claude Code v2.1.282 or later.